Three written by you, one added by OpenTelemetry: that is how the headers divide when Python code calls the Claude API over raw HTTP with trace context attached. You read the API key from the `ANTHROPIC_API_KEY` environment variable into `x-api-key`, set `anthropic-version` to `2026-10-21`, and set `content-type` to `application/json`. The propagator's `inject` call then supplies `traceparent` for the active span, which connects the API span to your trace.

```python
import os

from opentelemetry.trace.propagation.tracecontext import TraceContextTextMapPropagator

headers = {
    "x-api-key": os.environ["ANTHROPIC_API_KEY"],
    "anthropic-version": "2026-10-21",
    "content-type": "application/json",
}
TraceContextTextMapPropagator().inject(headers)  # adds traceparent
```